**Does it matter how a PDF reaches Claude under HIPAA readiness?**

*I read that PDF support is HIPAA eligible, so I assumed I could upload PDFs once through the Files API and reuse them. Is that fine?*

The delivery route changes the answer. PDF support in the Claude Messages API (`/v1/messages`) is eligible for both zero data retention (ZDR) and HIPAA readiness, but the HIPAA eligibility applies only to PDFs sent inline through the Messages API. A PDF sent through the Files API (`/v1/files`) doesn't get it. The Files API itself is eligible for neither ZDR nor HIPAA readiness, and it retains files until they are deleted or reach their configured expiration. To stay within HIPAA eligibility, send the PDF inline.